**Showing a list of earlier conversations**

Priya builds an internal research assistant on the Claude Agent SDK for TypeScript. Her users want a sidebar of their earlier conversations, and she has been keeping a separate table of IDs by hand to fill it.

The SDK gained functions for this in its 0.2 series. Version 0.2.53 added `listSessions()`, which discovers and lists past sessions with light metadata. That covers the sidebar. Version 0.2.75 added an `offset` option to `listSessions` for pagination, so Priya can load a long history page by page.

When a user clicks one entry and the app needs details for that session alone, the fit is the single-session metadata lookup that also arrived in 0.2.75:

```ts
getSessionInfo(sessionId, opts?)
```

To use listing, paging and single lookup together, Priya needs version 0.2.75 or later.